Which service account does the MCP tunnels setup component act with on Claude Platform (research preview)? It works that out from the Workload Identity Federation rule, whose ID `setup init` reads from `ANTHROPIC_FEDERATION_RULE_ID`. The organization ID and exactly one identity token variable are still read from the environment. Because the rule already determines the account, there is no need to set `ANTHROPIC_SERVICE_ACCOUNT_ID` separately.